**We have 26 specialist agents across the company and want one coordinator to reach all of them. Will Claude Managed Agents take that list?**

Not as one roster. The roster, declared in `subagents.predefined_agents` under the coordinator's top-level `multiagent` field (type `multiagent_20261001`, beta), accepts up to 20 entries. The `{"type": "self"}` entry, which lets the coordinator spawn copies of itself, may appear at most once and takes one of those entries, leaving 19 for other agents. Trim the list to the specialists that this coordinator needs. Duplicates are unnecessary, because each rostered agent can be spawned many times. Grouping specialists under sub-coordinators won't help either, since delegation is limited to one level.